**Design note: cost center chargeback for claude.ai projects**

*Goal.* Finance wants each claude.ai project's Claude Enterprise spend assigned to a cost center. The codes are maintained in a separate finance system, and there are more projects than anyone can label by hand. Chargeback, matching an outside system, large project counts and combined totals are the needs that project tags (beta) address.

*Approach.* Project tags are labels that the organization places on projects, and our system sets them through the Admin API. We use two tag keys, or categories, `cost_code` and `team`. In claude.ai these appear as "tags". Each project holds one value per key:

| Project | `cost_code` | `team` |
|---|---|---|
| Market analysis | `CC-4410` | research |
| Contract review | `CC-4410` | legal |
| Hiring plans | `CC-2075` | people |

*Procedure.* For each project, the sync job looks up the tag key, adds the value to the key's list if the key needs it, finds the project's ID, and then sets the tag.

*Report behavior.* Grouped by `cost_code`, the report shows two totals. Market analysis and Contract review combine under `CC-4410`, and Hiring plans stands alone under `CC-2075`. Usage counts toward the value in place when it occurred. If Hiring plans later moves to `CC-4410`, the usage from its time under `CC-2075` still counts toward `CC-2075`.

*Out of scope.* Spend limits for each member belong to the Spend Limits API. Claude's settings in Slack belong to the Claude Tag API, which has no connection to project tags.